Two account types, Enterprise and API, are the ones Anthropic's changelog attached to an announcement about three offerings becoming stable APIs. A reader checking the changelog's "Account type" field will find both values on the entry that moved the Files API, the Skills API, and Enterprise user management out of beta.